`"toolset_name": "computer"` travels in both directions with the Claude API's computer toolset (`computer_toolset_20260801`), the current form of computer use. It appears on each `tool_use` call, and your application repeats it on each `tool_result`:

```json
"toolset_name": "computer"
```

Send one `tool_result` per call, all in the next `user` message. Results for `screenshot` and `zoom` need an image. For any other member tool, such as `left_click` or `type`, the text `OK` is sufficient.